**Q: We got a customer portal export for a quote this morning, so I figure our response clock starts today. Does Claude for Manufacturing see it the same way?**

Usually not. The plugin's customer-inquiry-intake skill says the response deadline for a request for quotation (RFQ) is usually counted from the portal's date rather than the day the file reached you.

That is one reason the skill tells Claude to note the generation timestamp that portal exports carry. The other reason is staleness: an export pulled a week ago may no longer match what the portal says today. The skill also points out that the field names belong to the portal and come in an unfamiliar order, and it tells Claude to extract them into the intake form anyway.